# Worked Example: Matching Two Amazon Use Cases to MCP Tasks

SEP-1686, the Model Context Protocol (MCP) tasks proposal created on 2025-10-20, backed its motivation with use cases that Amazon saw internally and among external customers. Tasks let a client check a request's state and collect its result later by task ID. Two cases show how far that reaches.

**Case A: healthcare and life sciences analysis.** Customers tried to wrap computational tools that analyze molecular properties and predict drug interactions, handling hundreds of thousands of data points per job. The workflows took upwards of several hours, which made retries undesirable and created a need to check status actively. Their ideal had two parts: concurrent, pollable tool calls for operations lasting a few minutes, and push notifications for analyses on the order of hours. SEP-1686 supports the first part. For the second, it offers a framework that could be extended, so the fit is partial.

**Case B: enterprise automation platforms.** Large enterprise customers wanted internal MCP platforms that dispatch processes concurrently and collect the results later. Lacking explicit late retrieval, they were considering an application-level system outside MCP backed by webhooks. Their ideal was a built-in way to check ongoing work, so that they would not have to build notification systems around their own tool conventions. Status queries and late retrieval by task ID address that request.

**The common shape.** Both cases involve work that outlasts an ordinary request and response. The proposal sees the same concern in servers that front workflow-based APIs, citing CI/CD pipeline APIs, Workflows for Google Cloud and AWS Step Functions as examples.